**We run the Claude Office add-ins through Amazon Bedrock. I added `microsoft365.mcp.claude.com` to `mcp_servers`, but nobody can connect to it. Which setting did I miss?**

You didn't miss one. That address is the Microsoft 365 connector that Anthropic hosts, and it isn't supported in the Claude for M365 add-ins on a third-party platform, meaning a deployment through Amazon Bedrock, Google Cloud Vertex AI, Microsoft Foundry, or an LLM gateway. When the connector is listed in `mcp_servers`, where an organization lists MCP servers for the add-ins, users can't connect to it, and no setting on your organization's side changes that. The correct configuration is to take the entry out and leave it out of `mcp_servers`. Claude Desktop is unaffected by the removal, because it reads its own `managedMcpServers` key.